API_KEY_INVALID and API_KEY_DISABLED are two authentication errors of the Zoom Meeting SDK for Web, described in the error-code reference of the Zoom plugin for Claude. API_KEY_INVALID, code `3704`, means the SDK Key/Client ID is invalid, and the suggested step is to verify the SDK credentials in Marketplace. API_KEY_DISABLED, code `3710`, means the SDK Key is deactivated. Its solution is to re-enable the key in Marketplace or to create a new app.